A beekeeping-supply shop's monitoring vendor moved to a new hostname, and the developer of the shop's Claude-based product advisor wants to update where traces go. She can see the current settings but can't change them.

This is how permissions work for destinations in Claude Platform's OpenTelemetry export. A destination is the configuration holding an observability platform's OTLP endpoint and its authentication. In a Claude Console organization, the admin role adds and changes destinations, and the developer role views them, so she should ask an admin to make the edit.

Had the shop used Claude Models on Google Cloud (Anthropic managed), her IAM role would decide the matter. There, `roles/claude.admin` lets a person open the Console and add and change destinations, while `roles/claude.user` lets a person view them with the API.